**We evaluate models for our own product, so I'm curious: how does GC AI judge which model is good enough for legal work?**

GC AI, which makes a Claude-powered platform for in-house legal teams, evaluates leading models continuously, and it does so with real legal tasks. Anthropic's case study lists four areas that those tasks cover: research questions, contract analysis, legal drafting, and structured explanations. The key measure is a practical one, namely whether a lawyer can take the model's output and turn it into a final answer quickly. GC AI uses Claude Sonnet as its primary model for customer-facing workflows and reserves Claude Opus for more complex reasoning tasks.